**Service tickets and sales quotes handled with Claude**

Basic diagnostics on a service ticket can be run by an AI agent before a person takes over, and some IT service management teams deploy Claude-powered agents for exactly that sequence. On the revenue side, account summaries, CRM updates, quotes and proposals are prepared in real time with Claude. The teams doing this are customers of Workato, whose platform links Claude to business systems, as Anthropic reports in its case study.